**`SUPPORTED_IMAGE_TYPES`**

`SUPPORTED_IMAGE_TYPES` is a set in the TypeScript Model Context Protocol (MCP) client tutorial that lists the image media types the Anthropic Messages API accepts: `image/jpeg`, `image/png`, `image/gif` and `image/webp`. A `satisfies` clause checks the list against the Anthropic SDK type `Anthropic.Base64ImageSource["media_type"]`, aliased as `ImageMediaType`.

```typescript
type ImageMediaType = Anthropic.Base64ImageSource["media_type"];
const SUPPORTED_IMAGE_TYPES = new Set<string>([
  "image/jpeg",
  "image/png",
  "image/gif",
  "image/webp",
] satisfies ImageMediaType[]);
```